**Provisioning an MCP Tunnel: Three Jobs and Who Performs Them**

Before the tunnel stack for MCP tunnels (a research preview on Claude Platform) can run under Docker Compose, three jobs have to be finished: obtaining the tunnel token, generating a certificate authority (CA) and a server certificate, and registering that CA with Anthropic. The host's method of authenticating to the Tunnels API decides who does them.

*Programmatic access* is the recommended method. A container called the setup component authenticates through Workload Identity Federation and carries out all three jobs itself. This depends on the host having an OIDC identity provider, for example a cloud VM metadata server or SPIFFE. The provider issues a JWT, which the operator places in `ANTHROPIC_IDENTITY_TOKEN` after registering the issuer, setting the federation rule's subject and minting the token. Whatever audience is requested at minting time has to equal the audience on the rule.

Programmatic access offers two starting points. If the tunnel does not exist yet, the operator creates the federation rule on the Claude Console's Workload identity page (`platform.claude.com/keys/workload-identity`), leaves `TUNNEL_ID` unset, and lets the setup component make the tunnel. The alternative is to create the tunnel in the Console with **Set up programmatic access** turned on and then export its ID as `TUNNEL_ID=tnl_...`, so that setup attaches to it.

*Manual provisioning* is the path for a host with no OIDC identity provider. It has only one starting point, a tunnel created in the Console. The operator gets the token from the Console, produces the CA and server certificate personally, and registers the CA in the Console. This flow adds one host requirement, `openssl` version 1.1.1 or later.